**Q: Can I upgrade only the executor to Claude Fable 5.2 and leave Claude Opus 4.8 as the advisor? I like being able to read its advice.**

That pairing returns a 400 error. With the advisor tool, which is in beta, the executor is the model doing the work and the advisor is the model it consults. A Claude Opus 4.8 executor could use an advisor that answers in plaintext, Claude Opus 4.8 being one. A Claude Fable 5.2 executor takes just two advisors, so set the advisor's `model` to `claude-fable-5-2` or `claude-mythos-5-2`.

Both of those deliver advice encrypted, in an `advisor_redacted_result` block whose text your client can't read. Remove any code that depends on the advice text. Note that Claude Mythos 5.2 is available only to organizations verified through Anthropic's verification programs.